**Worked Example: Reading Basic RAG Results From Averages Down to Rows**

A developer studies the recorded baseline of the Claude Cookbook's Python guide "Retrieval augmented generation" (July 2, 2024), in which Claude 3 Haiku wrote answers from retrieved documentation chunks and Claude 3.5 Sonnet graded them. A re-run on current models may yield different absolute values.

**The averages.** Over 100 evaluation questions, the Basic RAG retriever reached average precision 0.4283, average recall 0.6592 and average mean reciprocal rank (MRR, which rewards placing a correct chunk early) 0.7367.

**The chart.** The guide's `plot_performance` helper shows such scores as a matplotlib and seaborn grouped bar chart on a fixed 0 to 1 axis. Labels carry two decimals, so these three values would read 0.43, 0.66 and 0.74. With several methods loaded, each gets one bar per metric, arranged in ascending order of `end_to_end_accuracy`.

**The rows.** Averages hide individual failures, so the developer turns to the per-question table, a pandas DataFrame saved this way:

```python
df.to_csv("evaluation/csvs/evaluation_results_detailed.csv", index=False)
```

Its columns are `question`, `retrieval_precision`, `retrieval_recall`, `retrieval_mrr` and `e2e_correct`, the last holding the judge's verdict. Two recorded verdicts illustrate that column:

- *False.* The reference answer on building multiple test cases in the Anthropic Evaluation tool called for clicking 'Add Test Case' and entering values for the prompt's variables. The generated answer missed those steps.
- *True.* The reference answer on Claude for Sheets said that it tests prompts across evaluation suites in parallel, faster than running chained prompts sequentially, and suits office tasks such as survey analysis and data processing. The generated answer captured both benefits.

For a failed row, the three retrieval columns beside `e2e_correct` show how well the chunks for that question were fetched.